The `/export` command, typed inside an earlier Cowork task that ran on a member's computer, saves that task's transcript as a zip file:

```
/export
```

The file is for reference only and can't be reopened as a task. In a Claude Enterprise organization moving to Chat and Cowork unified, admins should ask members to run it in each task they want to keep before Cowork is turned off, since those tasks then open read-only.